Users of a fitness-programming app sometimes see "Plan ready, ask me anything," type a follow-up, and get an error. The developer decides between the "done" and "out of funds" screens by reading the stop reason on the agent's thread events.

Thread events can mislead here. In Claude Managed Agents (beta), a session budget is a hard ceiling on spend at public list rates. A thread whose final request both crosses the cap and completes its turn reports `end_turn` on its own `session.thread_status_idle` event. The session, meanwhile, still reports `budget_reached`.

The signal to trust is the session-level `stop_reason`, found on the `session.status_idle` event. When it reads `budget_reached`, the session has paused at its budget, whatever the thread said, and a `user.message` is rejected with a 400 error. The app should show the "out of funds" screen until the budget is changed or removed.